**Q: I can't predict how many tools Claude will want for a question. How do I know when it's finished?**

Don't try to predict the number. With the Claude API, put the exchange inside a conversation loop and let each response decide what happens next. After every call, check one thing: is Claude asking for a tool? If it is not, that response is the final answer and the loop ends. If it is, your application runs the requested tool, sends the result back, and goes around again. The loop keeps running until Claude stops requesting tools, so the same code covers a question that needs one tool and a question that needs several in sequence.